**Avoiding duplicate jobs after a Claude Code summary**

Summarizing a Claude Code conversation does not stop work that was launched to run in the background. To keep Claude from launching a second copy of something still active, Claude Code tells it which tasks remain in progress once compaction is done. This handling covers two kinds of work: background commands and background subagents.